**Q: Where does JetBrains think autonomous coding agents fit alongside the IDE?**

JetBrains sees autonomous coding agents as a new AI tool that complements the traditional integrated development environment (IDE) and can increase end-to-end developer productivity, according to Anthropic's customer case study. Andrew Zakonov, a product leader of JetBrains' Junie coding agent, described the company's expectation: "We believe coding agents will open two doors. First, they multiply development speed and improve code quality. Second, they make coding more pleasant and fun by helping developers find better creative solutions." His remarks state what JetBrains believes coding agents will do.